An OpenTelemetry tracer provider, once registered by your application, causes the Anthropic Python SDK to emit spans. The SDK emits one span for each request that it sends. Registration happens on the application's side, and it's the condition for this tracing behavior. The resulting spans can be sent on to your observability platform, where the application's Claude API requests can then be viewed.